One decision belongs ahead of the Finish setup step of Enterprise Frontier Safeguards (beta): how a product for outside users will reach supported Covered Models (models that require data retention) under Legacy zero data retention. The data retention exemption won't do it, even if those users never prompt the model for open-ended responses. The two routes are accepting separate terms or, only when the company has no such promptable offering, asking for access without them. Timing matters because the product's organization gets a setting during Finish setup that you can't undo on your own, named **Customer use**.